# Design note: limiting network and credential access in Claude Code's Bash sandbox

A managed Bash sandboxing policy for Claude Code has the operating system restrict Claude's shell commands. This note covers three parts of such a policy and what remains open afterward.

## Where commands can connect

Two keys under `sandbox.network` work together: `allowManagedDomainsOnly` set to `true`, and an `allowedDomains` list. The sandbox network proxy then turns away any host missing from managed settings. That includes a host that Claude names for a command in auto mode. Each listed host is a possible destination for data, so the list should contain only what developers need.

## What commands can read

```json
{
  "sandbox": {
    "credentials": {
      "files": [
        { "path": "~/.aws/credentials", "mode": "deny" },
        { "path": "~/.ssh", "mode": "deny" }
      ],
      "envVars": [{ "name": "GITHUB_TOKEN", "mode": "deny" }]
    }
  }
}
```

For entries in `files`, the sandbox blocks reads of the path. For entries in `envVars`, Claude Code strips the variable from the environment it launches sandboxed commands with. The `~/.ssh` entry has a cost: git over SSH can fail inside the sandbox.

## Settings that loosen the sandbox

These `sandbox` keys stay off when the policy sets them to `false`:

- `enableWeakerNestedSandbox` and `enableWeakerNetworkIsolation`
- `allowAppleEvents`, `allowNestedUserNamespaces` and `allowNewRepositories`
- `filesystem.disabled`
- `network.allowAllUnixSockets` and `network.allowLocalBinding`

## What remains open

The proxy decides by hostname, so domain fronting can remain possible. Certain tools and commands run outside the sandbox under the policy, and developers can add to that group through `excludedCommands`. Bash sandboxing should not be treated as a security boundary.